When a requirements document is vague, the review assistant at a construction-software firm fills the gap with a guess and carries on. Product managers would prefer a question back before any analysis is built on an assumption.

A pattern for this appears in Anthropic's AcmeBot example, a role prompt for an enterprise chatbot on Claude. The user turn treats uncertainty twice. Among the rules for interaction is this instruction:

```text
    - If unsure, ask for clarification before proceeding
```

Among the scenario guidelines, which pair a situation with an expected response, is a sample reply for an unclear document:

```text
    - If unclear on a doc: "To ensure accuracy, please clarify section 3.2..."
```

The rule tells Claude to ask first. The sample shows what asking sounds like in the persona's voice, pointing at a specific part of the document. The developer copies both lines into the firm's Claude Platform prompt.